**What kind of thing comes back when I fetch an organization member from the Claude API?**

*I'm pretty new to this and writing a small wrapper around the call that gets a member by ID. I'd like to name my return type sensibly. Do I get a list with one item in it, or something else?*

You get a single object rather than a list. The Get User endpoint, `GET /v1/organizations/users/{user_id}`, returns an `OrganizationUser` object, which describes the member of the organization whose ID you put in the path. `OrganizationUser` is therefore a natural name for your wrapper's type. In the example 200 response, the object is the top-level JSON value, with keys such as `id`, `email` and `name` sitting directly in it.